A retail chain's IT coordinator drafts the list of networks that should be able to reach Claude and includes only headquarters. A colleague points out that regional managers work from branch offices and that remote buyers connect through the VPN.

That gap matters for IP allowlisting, which is offered only on Claude Enterprise plans and blocks requests from IP addresses that aren't on the organization's allowlist. Omitting required CIDR ranges, the address blocks written like `10.0.0.0/8`, could lock users out of Claude. The list should include office locations, VPN exit points and any other approved access points. The coordinator adds each branch office's range and the VPN exit points, checks for other approved places where staff connect, and only then shares the list with the chain's Anthropic Contact or Anthropic Support.